An orchestra's ticketing team says it works in its claude.ai project daily, but the ID in the developer's notes points to an archived classic project. She has to decide whether that ID is still the one to label.

An archived classic project might be one that was upgraded. The upgrade archives the classic project and creates a separate upgraded project in the new projects experience, with its own ID, and new work runs there.

She should ask the team for the URL of the project that they use and copy the ID after `/project/` and before any question mark. That ID goes to the project tag endpoints (beta, header `ce-project-tags-2026-10-09`). The archived ID also works, but a tag set with it after the upgrade stays on the classic project.